An engineering manager curious about how small tools get made with Claude asks where one such tool came from and how much instruction it took. Token Weather, the context-window forecast mod for Claude Code in anthropics/claude-code-playground, records its origin. It began as one of ten ideas that Claude wrote for mods. The pitch said that it answers "why did Claude forget that?" at a glance. The build prompt then chose this idea and two others by number:

> implement 1,2,7. give me zips for them. test them in claude code and get me screenshots of what they look like when used.

The manager can read the idea and the prompt in the mod's README, but not the full conversation. The build transcript was not shared, because the build ran in an internal workspace.